**Worked example: moving to Enterprise Frontier Safeguards with a Legacy ZDR arrangement**

A team on Claude Platform on AWS has a Legacy Zero Data Retention (ZDR) arrangement and wants Enterprise Frontier Safeguards (EFS), a beta feature, for part of its traffic.

Its administrator begins with the bucket. In the Claude Console's **Connect storage** dialog, **AWS account ID** shows the account used at sign-up. The team wants the bucket in a different AWS account, so she replaces the ID, creates and connects the bucket, and runs **Test setup**. After it passes, workspaces can use the bucket.

Next she looks at the current production workspace and finds the **Enterprise Frontier Safeguards** card marked **Ineligible**, because that workspace is on **Legacy ZDR**. The way forward is a new workspace, with the card selected while creating it. Production traffic stays where it is until the new setup has been checked.

With the bucket selected under both storage settings and the change saved, she still holds back real data. Sealed Safety Data, which consists of prompts, responses, and model reasoning encrypted in Anthropic's format, might go to Anthropic-managed storage until the bucket selection takes effect. Neither the newness of the workspace nor the Legacy ZDR arrangement prevents that.

She therefore sends only test requests containing no sensitive data and watches the bucket for a first new object under either prefix:

```
slab/
safeguards-data/slab/
```

When the first object arrives, she waits 10 more minutes. Until that time has passed, the workspace receives test requests only.